**Decision guide: does Webflow SEO & Lead Generation – Automations.app fit your task?**

Four questions help to match this plugin, which appears in the Claude marketplace on claude.com, against the job in front of you.

**Is the site built on Webflow?** The plugin is described as auditing a Webflow URL. If you have such an address, you have the input that the audit works from.

**Is the concern search visibility or collecting leads?** These are the two kinds of gap that the plugin converts into practical changes. SEO stands for search engine optimization, and lead capture means gathering information from prospective customers who visit a site. A gap of either kind is within its stated purpose.

**Does the problem sit in an area that it reviews?** Compare your concern with the plugin's coverage. Forms and tracking are on its list, and so is mobile performance. It also looks at redirects, at indexing (whether search engines record the pages) and at CMS page templates, where CMS means content management system. Someone unsure about a contact form and someone unsure about a redirect are both asking about areas that it reviews.

**Are the output and its terms acceptable?** By the account of its marketplace listing, the plugin delivers fixes in priority order along with a verification plan, and no account is needed to receive them. One caveat is stated there too: the results may finish with optional promotion of services from Automations.app or Poptin. If you intend to pass the audit to a colleague or client, read its ending first so that you know whether any such promotion is present.